# Review comments on a draft plan to make a community SDK an official MCP SDK

A team has written a community SDK for the Model Context Protocol (MCP) and drafted a plan to have it become official. A reviewer compares four of its lines with how the MCP SDK Working Group operates.

**Draft: "Our SDK already falls under the SDK Working Group."**
Review: This is incorrect for now. The repository sits outside the modelcontextprotocol GitHub organization, and the group does not govern third-party or community SDKs hosted outside it.

**Draft: "The SDK becomes official once the working group agrees."**
Review: A step is missing. The group does evaluate proposals to add official SDKs, but its consensus must be followed by Core Maintainer approval. Retiring an existing official SDK follows the same two-step path.

**Draft: "A passing conformance run on our feature branch satisfies the group's criteria."**
Review: The branch is wrong. The group's success criteria call for every official SDK to have a passing conformance run on its default branch, along with a published tier under the SDK Tiering System. For Tier-1 SDKs there is a further criterion, which is shipping support for each released specification version within the timeline that the tier requires. Decisions to advance or relegate an SDK's tier are written up with their rationale in GitHub Discussions.

**Draft: "The group's only venue is an hour-long meeting."**
Review: The working session runs 45 minutes on a biweekly schedule and covers release coordination, tier reviews, and cross-SDK design. The group also communicates in the `#general-sdk-dev` Discord channel and in the SDK Working Group category of GitHub Discussions in modelcontextprotocol/modelcontextprotocol.